**A spend cap message that names the cap's period**

Seeing both a period and a reset time in parentheses in a Claude Code spend cap message matches the format that the Claude apps gateway server produced starting with v2.1.225 and continuing until v2.1.319. The spend cap is the limit a gateway operator sets on your requests. On those server versions the message read like this:

```text
spend limit reached (daily; resets 2026-08-09 00:00 UTC)
```